The "Next Steps" list in the example Step 4 summary of the clinical-trial-protocol skill (Anthropic's healthcare plugin, GitHub repository anthropics/healthcare) gives five actions in order. The FDA item applies only if applicable, and IRB means Institutional Review Board.

```
Next Steps:
  1. Proceed to Step 5 to concatenate all sections into final protocol
  2. Review complete protocol after Step 5
  3. Validate sample size calculation with biostatistician
  4. Submit to FDA for Pre-Submission meeting (if applicable)
  5. Submit to IRB for approval
```